After a joint venture started, engineers at Ngozi's company began using Claude Desktop in the partner's Claude Enterprise organization. The partner blocks other accounts, Ngozi's company doesn't, and now those engineers can't switch back on the same computer login. Ngozi administers her company's Enterprise Admin Console and wants her organization reachable again.

The change has to be made by the partner's administrators. Ngozi goes to **Organization settings > Desktop 3P > Connection** and copies her organization's ID from **Value** under **Desktop sign-in**. She sends it to the partner and asks them to add it to their **Allowed organizations** list. If the partner doesn't use the admin console, their administrators find that list under **Security** in **Organization settings > Organization and access**.